**Briefing for a mobile test team: the Kobiton Testing plugin**

**Subject.** Testing is a plugin listed in the Claude marketplace for the Kobiton mobile testing platform. This briefing is for a team that already keeps Appium test scripts locally.

**Contents of the package.** The plugin ships a hook named SessionStart, which fires at the start of a session, and a pair of commands, /setup and /doctor. Its skills number five: run-automation-suite, monitor-test-run, create-test-run, drive-automation-session and run-interactive-session.

**Where credentials go.** Running /setup retrieves Kobiton credentials from the authenticated MCP server. The command saves them at this path:

```
~/.kobiton/.credentials
```

**Running existing scripts.** The relevant skill is run-automation-suite, which runs local Appium test scripts against Kobiton devices. The listing says to use it when a user asks to run mobile tests or to validate an APK (an Android app package), among other requests. It guides the user through four stages:

1. App upload
2. Device selection
3. Capability parsing
4. Local execution

**Following a test run.** A separate skill, monitor-test-run, handles a Kobiton test run that is already under way. It watches the run and narrates what is happening to the user. Its work includes reading the organization's live-remediation flag up front and surfacing the live-remediation URL. The skill does not stop polling when the first execution finishes: it continues until every execution in the run is terminal, that is, in a final state.